The Web Component View runbook in the Zoom plugin for Claude (Anthropic's knowledge-work-plugins repository) sets out the Meeting SDK lifecycle in four ordered steps under "Confirm Lifecycle Order":

1. Initialize the SDK and register event handlers.
2. Authenticate the SDK session/token.
3. Join or start the meeting or webinar with role-appropriate credentials.
4. Handle in-meeting events and network/media state updates.

Developers are meant to confirm that their integration follows this order before deep debugging.